An evaluation officer drafting questions for an AI trial wants to test more than whether the software runs. The International Rescue Committee (IRC) offers a model in its Burkina Faso pilot, which Kristy Crabtree, its global lead of technology for programs, said started from real-world constraints and was run "truly as an experiment."

The IRC asked four things. Could Claude efficiently generate high-quality visualizations from data in inconsistent formats taken from tally sheets? Would people trust those visualizations? Could they use them at sites with low or poor connectivity? And would staff bring them into their decision-making around programs? Crabtree told Anthropic the team wasn't sure how any of these would turn out, because it was a big change for people. She reported really positive results even in the early weeks, including results the team hadn't expected.